`ahrefs-broken-link-reclamation` belongs to Ahrefs Skills - Automations.app, a Claude marketplace plugin of twelve read-only Agent Skills for Ahrefs SEO research. The skill works from Ahrefs broken backlink data. From that data it proposes a small list of fixes, which are either URL restorations or equivalent redirects.